An SDK client for Claude Models on Google Cloud (Anthropic managed), such as Python's `AnthropicGoogleCloud`, is called the same way as the standard `Anthropic()` client once it has been constructed. Calls like `client.messages.create(...)` and those under `client.beta.sessions.*` keep their usual form. The clients are in beta, and the platform's per-feature limits still apply.

```python
from anthropic import AnthropicGoogleCloud

client = AnthropicGoogleCloud()
client.messages.create(...)
```